**The `/resume <session-id> (previous session)` entry in Claude Code**

This entry appears at the top of the Claude Code rewind menu when you ran `/clear` earlier in the same Claude Code process:

```text
/resume <session-id> (previous session)
```

Selecting it resumes the conversation that was active before `/clear` ran. It is temporary. The entry stays available until you exit Claude Code or resume a different session. Open the menu with `/rewind` to find it.